Role-based access to risk detection, which flags risky agent sessions in self-hosted Claude Managed Agents, divides between `admin` and the `developer` or `user` roles. All three roles can run a check. Administrators alone can do the following:

- Turn risk detection on or off.
- Select the agents to check.
- See what a check cost.
- Dismiss a session, which removes its flag.
- Turn on automatic pause.